The training/coaching session app is Scenario 3 in the Android Meeting SDK skill of the partner-built Zoom plugin for Claude. Such an app uses two Zoom meeting flows, breakout rooms and in-meeting chat. It also tracks lifecycle events, and those events serve two purposes in the scenario: recording attendance and producing session analytics.